**Shift-clicks, cursor clicks, and repeated keys in a Python desktop driver**

A shift-click reaches a Python subclass of `BetaAbstractComputerToolset20260801` (beta, Claude SDK) with `"shift"` in `input.text`, the modifier to hold. A click at the current cursor arrives with `input.coordinate` set to `None` instead of `[x, y]`. Both go to `left_click`, which has no return value; the text Claude gets is "Clicked." Text to enter comes as `input.text` on `type`. A repeated key press carries the optional `input.repeat` next to `input.text` on `key`, which can fall back to 1, as here with your own `self.display` wrapper:

```python
def key(self, context: BetaToolsetCallContext, input: BetaComputerKeyInput) -> None:
    self.display.press(input.text, input.repeat or 1)
```